After an upgrade from self-hosted Claude Managed Agents 0.14.0 or earlier, some agents may fail to start sessions while others silently lose their web tools. Both symptoms can come from one changed default: web tools now start out off. The blocked agents are those that name such a tool and leave it on. The fix is to turn on web tools, which covers `web_search` and `web_fetch`.